An auction house runs a Java agent that pulls lot descriptions through tool calls, hundreds per sale. To stop the history from ballooning, the developer wrote a helper that throws away the oldest messages, and the agent now forgets which lots it already priced.

Compaction fits better, because it replaces the long history with a summary. The Java SDK's tool runner, the helper that loops through tool calls, does not support the client-side `compaction_control` option. The route for Java is server-side compaction at a token threshold, which works together with the tool runner: add the `compact_20260112` edit to the request's `context_management` parameter.

The same instruction applies to the C#, Go and PHP SDKs, whose tool runners also lack `compaction_control`, and to the Python SDK in v1.0 and later.